**Q: Some of my variants from design-space-explore didn't regenerate. What happens to them when I run trade-study-report?**

Both skills belong to the Claude for Manufacturing plugin, and trade-study-report reads the variant manifest that `design-space-explore` outputs. Before any scoring happens, it looks for variants carrying either of these statuses:

```
status: regeneration_failed
status: skipped
```

A variant with either status is listed as an unevaluated option. It is excluded from the ranking, and the report states that it was excluded. The skill forbids two shortcuts: such a variant is never scored, and it is never silently dropped from the list.